**Beginner question: my Python agent was basically one `client.messages.create()` call inside `while True`. How many calls does Claude Managed Agents need for the same job?**

Four calls across three stages. You define an agent, start a session for it, then stream events while sending the task. Claude Managed Agents is in beta, and these Python SDK methods sit under `client.beta`. Here `environment` is an environment that you already have, and `task` is your prompt text.

```python
# 1. Define the agent
agent = client.beta.agents.create(
    name="Task Runner",
    model="claude-opus-5-6",
    tools=[{"type": "agent_toolset_20260401"}],
)

# 2. Start a session
session = client.beta.sessions.create(
    agent={"type": "agent", "id": agent.id, "version": agent.version},
    environment_id=environment.id,
)

# 3. Stream events and send the task
with client.beta.sessions.events.stream(session.id) as stream:
    client.beta.sessions.events.send(
        session.id,
        events=[{"type": "user.message", "content": [{"type": "text", "text": task}]}],
    )
    for event in stream:
        if event.type == "session.status_idle":
            break
```